"Company 101" is the block that spans pages 8-19 of the equity research initiation report template in the initiating-coverage skill, part of the equity-research plugin in Anthropic's anthropics/financial-services GitHub repository. The template assigns page lengths to its parts. Company History runs 2-3 pages, Management & Ownership runs 2 pages, Core Technology/Products runs 2-3 pages, and Customers & Distribution runs 2-3 pages.